Literature searches, hunting for existing solutions, open-ended exploration and investigations that stretch over several days all belong, according to Anthropic's math-olympiad skill, to a separate workflow named `math-research`. The skill draws this line so that its own no-time-limit fallback stays focused on one task: working out the given competition problem without outside help. That fallback, which lifts the time pressure but keeps the requirement to solve the problem oneself, is deep mode.